When an AI assistant needs semantic context for a table or a column held in an organization's enterprise data intelligence platform, Collibra's MCP server can retrieve it, according to the Collibra plugin's page in the Claude marketplace. The tool named for tables is `get_table_semantics`, while the tool named for columns is `get_column_semantics`.